Software for an Anthropic Cloud environment is listed by ecosystem in the beta Claude API. Python libraries go under `pip`, Node.js under `npm`, Go under `go`, Ruby under `gem`, Rust under `cargo`, and Ubuntu/Debian under `apt`, always as string arrays. These keys make up the `packages` object of a `cloud` config on `POST /v1/environments`, an object whose `type` is `"packages"` by default. One condition applies: with `limited` networking, the request also needs `networking.allow_package_managers` set to `true`.

```json
"packages": {
  "type": "packages",
  "pip": ["pandas"],
  "npm": [],
  "apt": []
}
```